**How do I let a model pull in content from the web through MCP?**

*Total beginner here. I'd love for my assistant to read an online article I point it at, and I'm hoping something official already exists so that I don't have to build it.*

It does exist, and it is called Fetch. Fetch is one of the current official reference servers for the Model Context Protocol (MCP), the standard whose servers let Large Language Models (LLMs) securely access tools and data sources.

The Fetch server does two things: it fetches web content, and it converts that content for efficient LLM usage. You can read its code on GitHub in the `modelcontextprotocol/servers` repository, in the `src/fetch` folder.